Showing peer-by-peer numbers and then summarizing them statistically is mandatory for the comps table in an initiation report drafted with Anthropic's initiating-coverage skill. A comps table compares the covered company with similar listed companies, called peers. The required layout has two parts: first the individual data for each peer and for the covered company, then the statistical summary. This rule governs the "Comparable Companies Analysis" figure in the skill's report template, which ships in the equity-research vertical plugin of the anthropics/financial-services repository on GitHub.